When a Claude Code trace shows that Bash ran but not which command, or that Edit ran but not on which file, the gate for those details is off. The command string (`full_command`), the Read, Edit or Write target (`file_path`), the Skill tool's `skill_name`, and the `subagent_type` of an Agent or legacy Task call all reach the `claude_code.tool` span only under one environment variable. In Claude Code's beta OpenTelemetry tracing, that variable is `OTEL_LOG_TOOL_DETAILS`.